A sales enablement specialist built a few clever automations, but none of his teammates can run them, so he remains the only one moving faster. Kate Hostetler of Miro described the same bind to Anthropic. Before Claude Cowork, her project context was scattered across Slack threads, meeting notes, emails, docs and Miro boards, and she spent more time gathering, reconciling and distributing information than thinking. She had started automating, but in her view Claude Code's learning curve is steeper and the terminal is intimidating, so what she initially automated mostly stayed locked to her. She could not easily hand things off or bring her team along. According to Hostetler, a Senior Product Marketing Manager, Claude Cowork closed that gap because it is collaborative and far more approachable.